A moving-company estimator on Claude Haiku 5.5 reasons through the first quote, then sends later turns with `thinking: {"type": "disabled"}`. When a customer changes the address, the backend patches the original message and assumes that old reasoning no longer matters.

It still matters. Thinking blocks already in the history remain subject to the prefix check, which tests whether the conversation before each block is unchanged. With thinking disabled (accepted at effort `high` or below), the `drop_block` mode that discards mismatched blocks is unavailable, because sending `block_binding` alongside it is a 400.

Two approaches work. The backend can append the new address as a fresh message, keeping the history append-only, or it can strip the thinking blocks from the edited turn on. To see which blocks fail, note that an edited history sent with thinking disabled and the beta header alone was observed to list `thinking_mismatch_allowed`.